To see how a change in a prompt can alter Claude's response, learners in Anthropic's GitHub prompting course were given a place to tinker with each lesson's examples. It appears at the foot of every lesson under the name "Example Playground." Answers are available separately, in a key hosted as a Google spreadsheet. Both features are part of the Prompt Engineering Interactive Tutorial, written for models that have since been retired.